**If I never touch the thinking settings in Claude's Messages API, what do I get? I'd honestly rather leave things alone.**

You get selective reasoning that stays out of sight. In the default behavior, Claude thinks (works through the problem before answering) when a request calls for it, and the response omits the text of that thinking.

Leaving it alone is the right choice when two things are true: your app shows users only the answers, and the quality and cost of those answers meet your needs. One caveat is that the Messages API has thinking on by default, but where it is off by default you have to set the `thinking` parameter to turn it on.